A student building a React to-do app for a portfolio noticed that ticking a task off waited on the server before anything changed, and the list flashed empty on first load. Before adding a plugin to Claude, he wanted to know what was actually inside it.

The Smooth UX plugin, by Thinh Le, includes a single skill named `smooth-ux`. According to the skill's description, it makes a web app "feel responsive and alive." Three of the behaviors it describes fit his app directly. Every click answers with pressed, busy and done states. Predictable actions, such as his checkbox, update optimistically and revert on failure, so the tick appears at once and is undone if the request fails. Slow data shows content-shaped skeletons, placeholders shaped like the content, in place of his empty list.